Ingrid struggled with Secured Transactions in her second year and listed it as a weak essay subject. Her jurisdiction gives the NextGen Bar Exam, and she is about to spend a weekend on the topic.

The `bar-prep-questions` skill in the law-student plugin of Anthropic's claude-for-legal repository tells Claude to flag any weak subject in the student's practice profile that the student's exam does not test. According to the skill, NextGen does not test Secured Transactions as a standalone subject. The flag for Ingrid's case offers three options:

- (a) skip it
- (b) drill the UCC Article 9 concepts that may appear inside integrated NextGen questions
- (c) drill it anyway, out of curiosity or because she is auditing the area

The decision stays with Ingrid. The flag exists because every session is scoped to the subjects actually tested on the student's exam.